**A 529 during compaction in the Claude Messages API**

A temporary problem on the server side can keep the Claude Messages API from finishing a compaction, the step that summarizes conversation content into a `compaction` block. The API then answers with status 529, in contrast to compaction errors such as `compaction_block_misplaced`, which use 400. Because the cause is transient, the caller should send the request again. The error code for this case is `compaction_unavailable`.